**We currently pull the whole version history of a Managed Agents memory store and filter client-side to see what one session changed. I assumed the API couldn't narrow it. True?**

No, the endpoint filters for you. ListMemoryVersions in Claude Managed Agents (beta), `GET /v1/memory_stores/{memory_store_id}/memory_versions`, lists the immutable per-mutation snapshots of a store's memories and accepts these filters:

- `memory_id` selects one memory, meaning one text document in the store.
- `operation` selects `created`, `modified` or `deleted` versions.
- `session_id` selects by session.
- `api_key_id` selects by API key.
- `created_at_gte` and `created_at_lte` set lower and upper bounds on creation time.

For your case, pass `session_id` and drop the client-side pass. The matching versions are returned newest-first.